`networkPolicy.egress.mcpServers` is the list in the Claude Enterprise MCP tunnel Helm chart's egress policy that names the MCP servers that the tunnel pods may reach. While it's empty, the policy allows all pods in the release's namespace. That default ends with the first entry. From then on, the list must include each server that you route to, even the ones in the release's own namespace.